An administrator at a small firm once used a tool that only got better when a technical person reconfigured it. Looking at a newer chat-based option, she asks whether it improves with use. Anthropic's case study on Agemo's CodeWords platform says that it does. Cody, the Claude-powered AI workflow builder in CodeWords, self-improves through continuous learning as it orchestrates new workflows and generates new code that follows CodeWords' rules and standards. The case study also states how the product improves itself: CodeWords reviews product usage and suggests updates to its own context. The study listed improvement over time without technical intervention as one of the things that users of automation systems need.